**Q: In what situations might the thinking-mismatch diagnosis header never reach my code, even though a Claude conversation really broke?**

Two delivery gaps are known for `anthropic-thinking-prefix-mismatch`, the header that explains why a replayed thinking block failed on preserved-thinking models such as Claude Fable 5.2. It can be missed on streamed responses, which is why the replay script `drop_block_probe.py` may print no "why:" line under `--stream`. A partner cloud's proxy is also not guaranteed to forward it.

The header is unpublished too, and may change or stop without notice. Read its absence as "no diagnosis", never as "no break". Detect breaks by diffing consecutive requests with `prefix_diff.py`, and confirm them in `input_transformations`, the Messages API body field that comes with the beta header `thinking-binding-controls-2026-08-01`.